GitHub Actions identity tokens include a `jti` claim, and Anthropic's default is to accept such a token a single time. This affects Claude Workload Identity Federation jobs that configure the `ant` CLI through environment variables or through `--federation-rule`, `--organization-id`, `--service-account-id` and `--identity-token-file`. Each command then repeats the token exchange, so the second one to present the same token is rejected. Caching the access token from one command to the next avoids this, and that is what a federation profile does.